**Nothing is working, yet the agent update fails**

No thread is active, the session looks quiet, and an update to the session's `agent` still returns 400. In Claude Managed Agents (beta), this happens when a workflow run, the background execution of a program the agent wrote, is paused. Pausing doesn't close a run, and it doesn't stop the clock on the run's lifetime either. Unless the run is continued or stopped, it holds the `agent` update back until that lifetime runs out. At that point it can finish straight from the pause with `timeout_error`.